**I believe plugin-dev's plugin-structure skill comes with sample layouts at a few levels of complexity. Is that so?**

Yes. The plugin-structure skill in Anthropic's plugin-dev toolkit for Claude Code plugins includes three example structures: minimal, standard and advanced. Two reference docs accompany them, component-patterns and manifest-reference, along with the skill's core `SKILL.md`. The skill triggers on phrases such as "plugin structure", "plugin.json manifest", "auto-discovery" and "plugin directory layout", and it is the one to use when starting a new plugin, organizing components or configuring the manifest.